Prefill, on Claude Sonnet 5.6 (`claude-sonnet-5-6`), is a request setting that can return a 400 error. The term refers to a request in which the developer supplies the beginning of the assistant's response for the model to continue. Anthropic names prefill together with forced tool use and sampling parameters as examples of settings that can fail this way. A project that relies on prefill with an earlier model should be compared against the "Request requirements" in the Claude Sonnet 5.6 migration guide, at https://platform.claude.com/docs/en/models/sonnet-5-6/migration-guide#request-requirements.